Knowing that a feature works on Vertex AI says nothing about the Google Cloud platform that Anthropic runs, and the reverse is also true. Suppose a team has confirmed a Claude feature on Vertex AI and then moves to Anthropic's offering. It has to check support again, since Vertex AI's availability doesn't carry over. Anthropic's offering is called Claude Models on Google Cloud (Anthropic managed); Google's Vertex AI appears in the docs as "Claude Models on Google Cloud (Google managed)".